Priya maintains a small eval for a support-ticket classifier and wants one function that runs a single model configuration over all her examples and tracks time, tokens and spend. The eval-audit-and-sweep skill, from Anthropic's "Picking the Right Model" Code with Claude workshop in anthropics/cwc-workshops, has an example in its sweep.md reference: `run_cell(model, thinking, effort, examples, run_one, judge, price)`. A cell is one combination of model and parameters. The wrapper is meant to be adapted to her framework, not copied verbatim. It times each example with `time.monotonic()`, sums input and output tokens, counts the judge's passes, and prices the tokens per million:

```python
    for ex in examples:
        t0 = time.monotonic()
        pred, usage = run_one(ex, model=model, thinking=thinking, effort=effort)
        dt = time.monotonic() - t0
        secs += dt; lats.append(dt)
        in_tok += usage.input_tokens
        out_tok += usage.output_tokens
        passes += judge(pred, ex.expected)
    cost = in_tok / 1e6 * price[0] + out_tok / 1e6 * price[1]
```